A ski-resort booking platform reads its developers' desktop session transcripts from the most recent message backward. One very large session fails partway with a 400, and the on-call engineer has been halving the page size without success.

The response carries `transcript_page_read_limit_exceeded` in `error.details.error_code`. For a newest-first (`order=desc`) read in the Claude Compliance API, lowering `limit` is not a reliable way around this error, and retrying does not help. The fix is a new walk (one pass through the session's pages) in oldest-first order:

```text
GET /v1/compliance/apps/sessions/local/{session_id}/messages?order=asc
GET /v1/compliance/apps/sessions/local/{session_id}/messages?order=asc&page={next_page}
```

The first request has no `page` parameter, and `order` can be omitted instead of set to `asc`. The engineer raises the client's request timeout to at least 5 minutes for this walk and passes each `next_page` value back unchanged until it is `null`. If an oldest-first request returns the same error, it is not retried.